**How can we test Claude Approvals without it approving anything for real?**

Use observe mode, which is where Anthropic recommends starting. Claude Approvals is the Claude Ship agent that applies a team's approval policy to GitHub pull requests, and in observe mode it posts its decision but approves nothing. Compare those decisions with what your reviewers decide. When they match, enforce the policy, require the check in GitHub, and add more repos. Observe mode can still cost money, because a policy that uses Claude's review triggers a billed review from Claude Ship's Code Review agent.